Before a cite, a quotation or supporting authority goes into a brief, memo, outline entry or exam answer, a law student should look it up on Westlaw, CourtListener or the school's research tool. The stated reason is that this material is AI-generated and unverified, and AI-generated citations are sometimes misquoted or fabricated. That warning, labeled "Citation check", is the final item in the default template that `/law-student:case-brief` uses in Anthropic's claude-for-legal law-student plugin.